**Isn't changing a dozen things in one round bad practice? I was taught one change per round, always.**

One change per round is the normal rule when hill-climbing a Claude-powered app on an eval, since it tells you which change produced which effect. The breadth pass, which adds minimal coverage for every uncovered dimension at once, breaks that rule on purpose, for three reasons.

First, the dimensions are independent of each other. Second, the question being asked is coverage, not attribution: you want the gaps filled, and you don't need to credit a particular fix. Third, no single dimension would move the score enough to measure on its own, because each costs only one or two cases. Testing them one by one wouldn't give you a readable result anyway.